Lines like `new Anthropic.Models.Messages.MessageCreateParams` clutter a property listing tool. Its C# developer spelled out full namespaces everywhere because one file writes short descriptions through `client.Messages` and runs a long buyer chat through `client.Beta.Messages`.

An alias is tidier. Both namespaces in the Anthropic C# SDK define a `MessageCreateParams`, and importing both normally triggers the ambiguous reference error CS0104. Importing the beta namespace and aliasing the other avoids the clash:

```csharp
using Anthropic.Models.Beta.Messages;
using NonBeta = Anthropic.Models.Messages;

var descriptionParams = new NonBeta.MessageCreateParams
{
    Model = "claude-opus-5-6",
    MaxTokens = 16000,
    Messages = [new NonBeta.UserMessageParam { Content = "Describe a sunny two-bedroom flat." }]
};
var response = await client.Messages.Create(descriptionParams);
```

In this file a bare `MessageCreateParams` is the beta class, suited to `client.Beta.Messages.Create(...)`, and `NonBeta.MessageCreateParams` is the non-beta one. A file with no non-beta types should skip the alias and import only the beta namespace.